**`client.beta.messages.tool_runner` in Ruby takes tool instances**

`tool_runner` creates the Anthropic Ruby SDK's beta tool runner, which executes tools as Claude calls them. Its `tools:` argument holds instances of your `Anthropic::BaseTool` subclasses, so each class is followed by `.new`. Calling `run_until_finished` returns all messages, and the last line prints each one's content.

```ruby
client = Anthropic::Client.new
runner = client.beta.messages.tool_runner(
  model: Anthropic::Model::CLAUDE_OPUS_5_6,
  max_tokens: 1024,
  tools: [GetWeather.new, CalculateSum.new],
  messages: [{role: "user", content: "Weather in Kyoto? And 19 + 23?"}]
)
all_messages = runner.run_until_finished
all_messages.each { |msg| puts msg.content }
```